**Diagnosing a wrong build or repeated rediscovery in Claude Code**

Suppose the result of a Claude Code session doesn't match what the user pictured, or each new session begins with Claude working out a fact it already worked out before. The likely cause is a gap in what Claude knows: the repository, which Claude can read, doesn't give it that information. The fix is for the user to state it, a practice summed up as telling Claude what it can't see.